**Append freely, edit cautiously**

Two kinds of change are possible in a Claude Messages API conversation with async tools and thinking blocks. New material at the end, such as a running result or a late result for an async call, is accepted without trouble. Revisions carry risk: rewording a result that precedes a response with a thinking block, modifying the wait tool entry, or introducing that entry. The mechanism behind the difference is the prefix check of preserved thinking, a supported feature, and the consequence of failing it depends on the model in use.